An independent filmmaker wants help producing concept art and short test clips, but he does not want to learn the interface of each media model separately. He asks a colleague whether any assistant could sit between him and those models. The colleague suggests fal Agent, a creative agent built on fal's generative media platform and powered by Claude. According to fal's listing on the Claude Marketplace, the agent has access to leading generative media models through fal's API, the programming interface that connects to those models. fal presents the agent as "your AI creative partner." For the filmmaker, this means he works with one Claude-powered agent, and the agent reaches the image, video, audio and 3D models through fal's API.